Filling a gap in a damaged ingredient list is a job for Web Search in Claude, but understanding the whole background of a recipe asks for more depth. For that, Claude can gather material from historical sources, culinary databases and recipes the user has saved in connected tools, and combine it into one cited report. The feature to enable for this fuller investigation is Research.